The trusted organizations list, which lets another organization's credentials work in Claude Managed Agents (beta) sandboxes, is unavailable when the organization running the session meets any of these conditions:

- HIPAA readiness is turned on.
- It is on Claude Platform on AWS.
- It is on Claude Models on Google Cloud (Anthropic managed).
- It belongs to a K-12 school or district.

Such an organization has to move the Claude API calls out of the sandbox.